**Saving a teammate's answer to Claude Tag channel memory**

Channel memory in Claude Tag can hold answers that no doc contains. Some questions in a Slack intake channel have nothing to cite, so a person on the team replies in the thread. If that answer will come up again, tell Claude to save it:

```text
@Claude remember for this channel: conference sponsorships are capped at $5,000, and the events lead approves each one.
```

The next person who asks the same thing receives the answer from channel memory and does not wait for the team.